**Decision guide: which figure does an alts brief use?**

In Anthropic's Claude for Financial Advisors plugin, the alts-brief skill reads alternative-investment data from iCapital, Addepar and CAIS, and no platform outranks another. When several of them report one fund, Claude is to settle each field separately by working through four cases in order.

**1. Does only one platform return the field?** Use that platform's value and say so, as in "vintage year per Addepar". A platform that answered without the field, or returned it empty, has supplied nothing to set against it.

**2. Do the figures carry different as-of dates?** This is lag. Net asset values (NAVs) for alts are marked on each platform's own schedule, and one platform is often a quarter behind another. Use the latest-dated figure, count the fund once in every total and flag, and state which figure was used. The older figure is shown with its platform and date but feeds no total or flag, including the stale as-of flag. The advisor is not asked to choose. Figures orders of magnitude apart are never lag and fall under the Magnitude-Conflict Convention instead.

**3. Do they agree at the same as-of date?** Write the figure once and label it with every platform that gave it. If a NAV agrees only because one platform rounds, show each as given and use the unrounded one.

**4. Do they disagree at the same as-of date?** Commitment and called-to-date must match exactly, NAV must match to rounding, and undated facts such as a lockup end or a call's due date must agree too. Anything beyond that is a genuine conflict. Pick neither figure and ask the advisor a blocking question before finalizing, never one of the brief's "For the advisor" questions. A brief written before the answer says it is a draft with the conflict open.

Only the fourth case stops the brief.